The 100,000-character threshold on MCP tool output in Claude Managed Agents (beta) decides how a large result reaches the model. When a tool on a Model Context Protocol (MCP) server returns more than 100,000 characters, roughly 25,000 tokens, the platform automatically saves that output as a file in the sandbox. What the model gets back is a truncated preview plus the path of the file, and it can read the complete result from that path.